A dog-training advice service on `claude-opus-5-5` is in production, and nobody has configured what happens when the app edits content ahead of one of Claude's thinking blocks. Such a block fails the Claude API's prefix check. The on-call engineer wants to know what to watch.

It depends on `thinking.block_binding.prefix_mismatch_behavior`. If the team leaves it unset, they need to monitor production traffic for failing thinking that reached Claude.

The other route is to handle failures in code. Send the beta header `thinking-binding-controls-2026-08-01` and the value `"error"` on all requests, so a failure is a 400 on every model. Log each 400 whose message contains "The block is bound to a different conversation". Then move that one conversation to `"drop_block"` for all later requests, store the choice with it, and resend once so the owner's chat carries on.